Git 2.31 is the oldest version that lets Claude Code bundle and upload a local repository for a cloud session on macOS, Linux, and WSL, and the checkout's layout has to be a supported one too. If either requirement is unmet, `claude --cloud` starts no session. You instead get an error that identifies the cause and the change to make, recognizable by the words `Not uploading this working tree:`.